**If we connect Microsoft 365 to Claude, does Claude get some kind of admin-level view of everyone's files?**

No. The Microsoft 365 connector works per person: each user signs in with their own work or school account, and Claude then acts as that user. Its reach is capped by that account's existing access, so Claude can open or modify only the things the person's Microsoft 365 account could already open or modify. As an example, a team member who has access to a project's SharePoint site can ask Claude for a summary of the documents stored there. A colleague without access to that site can't get at those documents through Claude, because Claude is working with the colleague's account and its permissions.